A lab technician keeps protocols in OneNote and retypes steps into Claude Desktop whenever she wants them turned into a checklist. She wants Claude to open the page itself.

The local Microsoft 365 connector supports this with three tools. `onenote_list_notebooks` lists OneNote notebooks with their sections, and `onenote_list_pages` lists the pages of a section. Both need the scope (permission) `Notes.Read` or `Notes.Read.All`. `read_resource` fetches a specific item, such as a message, event, file, or OneNote page, so it retrieves the protocol once the page is found.

Neither Notes scope is in the standard read set. An administrator grants admin consent in Microsoft Entra before listing one in the entry's `scope` field, and every device needs Claude Desktop 19.9903.0 or later first. OneNote isn't available where `azureCloud` is `us-gov-high` or `us-gov-dod`, and a `sensitivityLabels` list makes the connector refuse every OneNote page.